After configuring automated reviews for his team, Samuel opened a throwaway pull request to try them out. Nothing showed up in its checks, and he can't tell which part of the setup he missed.

For Code Review, the Claude Code feature that reviews GitHub pull requests, a started review appears as a **Claude Code Review** check run. When none appears on a test pull request, an Owner or Claude Ship admin should open **Organization settings > Claude Ship** and confirm two things there: the switch under **Review** is on, and the repository is listed under **Repositories**. A third check is that the Claude GitHub App has access to that repository.

If all three hold, Samuel should look at how the review starts. With automatic reviews, a draft must be marked ready for review, and a **Manual (@claude review)** repository needs a comment.